**Questions and answers: checking Claude Tag's work**

*When does checking begin?*
It begins in the request. Before handing a task to Claude Tag (`@Claude` in a workspace channel), decide how you will tell whether Claude got it right. Three options are to supply a rubric for a good result, to ask Claude to link its sources, and to ask it to keep what it verified apart from what it inferred.

*Can a teammate correct the work while it runs?*
Yes, when the task is in a channel. Claude reacts to the request, posts a brief note that it has begun, and works on without the requester. Anyone in the channel can reply to add context or change the plan, and because the thread holds everything, another person can take over the task.

*Is a finished result ready to use?*
It should be reviewed first, with more care when the stakes are higher. The thread does not come with the dashboards or documents normally used for comparison, so the links, files or queries that Claude cited are the way to trace its answer. If the result needs adjusting, Claude's checklist records what it actually did.

*How does a correction carry over to later tasks?*
A missed team pattern can be saved with `remember for this channel`, which puts it in the channel's notes for the benefit of everyone in the channel. The team's method of checking work counts as such a pattern.

*What is a good way to practice?*
Run one real task in about 15 minutes. Send the request in the channel where the material is, add one thing by replying in the thread while it runs, review the result against its links, and save one correction.